# Questions and Answers: Browser Microphone Capture with Zoom Scribe

**Where does this guidance come from?**
It comes from the Scribe 5-Minute Preflight Runbook, a checklist in the `scribe` skill of the partner-built Zoom plugin for Claude (repository anthropics/knowledge-work-plugins). The checklist is run ahead of deep debugging and spans product choice, credentials, modes, storage and webhook inputs, post-processing, quick probes and a decision tree. Microphone capture appears under mode selection and again in the decision tree.

**What is pseudo-streaming?**
The browser records short chunks of audio repeatedly and uploads them through the async wrapper around fast mode, Scribe's mode for a single short file. The result is incremental transcript updates without holding one long browser request open.

**How long should chunks be?**
The runbook recommends beginning at `5 seconds` and accepts anything in the `5-10 seconds` range. Only `2-3` chunks should be in flight at the same time.

**Can one continuous recorder supply all the chunks?**
The runbook says not to assume that later chunks from this call will always be independently transcribable:

```
MediaRecorder.start(timeslice)
```

It advises rotating the recorder for each chunk, meaning restarting it, so that every uploaded blob is a standalone file.

**Why does the first chunk transcribe while the rest come back empty?**
When chunk 1 works and chunk 2 onward is empty, the runbook's diagnosis is a recorder/container boundary issue. Restarting the recorder per chunk is the fix it gives.

**Is this the way to ship live transcription?**
The runbook says not to treat it as the default production solution. It prefers `rtms` when the need is a live-audio product instead of a browser demo, and says to switch to `rtms` when a feature needs true continuous low-latency media instead of chunked uploads.